**First day with Claude in Java. To test streaming I'd like the smallest request that makes sense. What do I build, and where do I pass it?**

Build a `MessageCreateParams` and hand it to `client.messages().createStreaming(params)`. A sample request in the Anthropic Java SDK sets three things on the builder, namely the model, the token limit and a user message:

```java
MessageCreateParams params = MessageCreateParams.builder()
    .model("claude-opus-5-6")
    .maxTokens(64000L)
    .addUserMessage("Write a haiku")
    .build();

try (StreamResponse<RawMessageStreamEvent> streamResponse = client.messages().createStreaming(params)) {
    // read the events from streamResponse.stream()
}
```

Here the model is `claude-opus-5-6`, the limit is written as the long literal `64000L`, and the prompt asks for a haiku. `.build()` comes last and produces the object that `createStreaming` receives.